Create Tunnel and List Tunnels are two endpoints of the Claude platform's Tunnels API that share the path `/v1/tunnels` and differ by HTTP method. Create Tunnel uses POST, and List Tunnels uses GET. Both require the same beta header.

```
POST /v1/tunnels
anthropic-beta: mcp-tunnels-2026-06-22
```

```
GET /v1/tunnels
anthropic-beta: mcp-tunnels-2026-06-22
```

The Tunnels API is in research preview and may change without a deprecation period.